**Can a `/loop` task keep my Claude Desktop SSH session alive past the host's time limit? It's doing work, after all.**

No. In an SSH remote session, the Claude Code engine runs on the host and can start a turn by itself while Claude Desktop is disconnected, for example when a `/loop` task comes due. That kind of turn neither pauses nor restarts the count toward the unattended time limit that an administrator can set on a Linux host. If the turn is still running when the limit arrives, it ends along with the engine.

What affects the count is the connection: it doesn't run while Claude Desktop is connected, and a reconnection starts it over. The limit requires Claude Desktop 6.6395.0 or later on each device.